**A whole lab goes quiet for a season**

A glaciology group is leaving for four months on the ice with little connectivity, and nobody will be using the lab's Claude workspace. The professor assumes that the free seats will simply be waiting when everyone returns.

That isn't assured on the Claude Team plan for scientists, the discounted Team subscription for verified academic and non-profit research groups. If a group has no activity for 90 days, Anthropic may return it to standard Team pricing, so that discounted seats go to active researchers. A four-month absence passes that threshold.

Anthropic emails the workspace admin before making the change. If the professor is the admin and will be away with everyone else, she should plan how that email gets read during the trip.